Group and custom-role requests in the Admin API were part of the Claude Enterprise (claude.ai) user management beta released on July 14, 2026. They let an organization manage groups, manage group membership, and read custom roles. Unlike member and invite requests, they required a beta header:

```http
anthropic-beta: ce-user-management-2026-07-13
```

Every user-management `GET` endpoint could also be called with an Admin API key that has the `read:org_audit` scope.